Exact wording matters in some recent turns, such as a user's latest request, and a Claude message thread restarted after threshold compaction (beta `compact-2026-01-12`) can retain them verbatim. Finish the create request on a `user` message and, on models with preserved thinking, strip `thinking` and `redacted_thinking` blocks from whatever you carry over. The kept turns go right after the `assistant` message that contains the summary's `compaction` block.